After describing a deliverable and its grading criteria to an agent session, a developer might expect to send one more message telling the agent to go ahead. Claude Managed Agents (beta) does not require that step. Receipt of the goal is itself the trigger, and the agent starts immediately without waiting for a user message event. The single event that both states the goal and launches the work is `user.define_outcome`, which carries the task description and the rubric, a markdown document of scoring criteria.